In Claude Platform prompt engineering, long context prompting is the careful arrangement of a prompt whose input is large or data-rich, at 20k+ tokens. It consists of three techniques for current Claude models, a group that includes Claude 4.6 and later models and Claude Haiku 4.5. The long material goes at the top of the prompt. Each document, along with its metadata, is wrapped in XML tags. Finally, the prompt asks Claude to quote the relevant passages of the documents before it carries out the task.